The night before a school board meeting, a principal rehearses her budget talk and hunts for the way to fill the projector screen with her slides. She built the deck in standalone Claude Design (claude.ai/design) and has since moved it to Claude. A moved slide deck has a play icon at the top right, and clicking it presents the deck full screen in a computer's browser.

Two limits affect her plan. There is no presenter view for a moved deck, so she can't rely on one during the talk. She also hoped to show a one-page enrollment chart from another moved project the same way, but full screen applies only to slide decks: other moved pages have no full-screen mode.